The RingCentral Chat plugin for Claude can send Adaptive Cards into RingCentral Team Chat. An Adaptive Card, as the plugin's Claude marketplace listing describes it, is a way to present a message in a team chat in a rich, interactive and structured form. The feature is listed as "Rich Content & Adaptive Cards," and the plugin's tools include one named `manage_adaptive_card`. The integration is in Beta.